**Q: Streaming with the Claude Messages API. Where's the stop reason?**

It's in the `message_delta` event, under `delta.stop_reason`. That event's `delta` object has four fields, and any of them can be null: `container`, `stop_details`, `stop_reason` and `stop_sequence`. Next to `delta`, the event has a `usage` object of type `MessageDeltaUsage`, which reports billing and rate-limit usage.

An illustrative event, with `usage` trimmed to one field:

```json
{
  "type": "message_delta",
  "delta": {
    "container": null,
    "stop_details": null,
    "stop_reason": "end_turn",
    "stop_sequence": null
  },
  "usage": {"output_tokens": 42}
}
```

Here `"end_turn"` means the model reached a natural stopping point. `stop_sequence` names which of your custom stop sequences was generated, if any, and `stop_details` holds structured refusal information.